A biotech software company has a product organization and a separate research organization on the Claude API. An engineer has been swapping logins between Terraform runs to deploy to each one.

The Anthropic Terraform provider can act as several identities in a single configuration. Each extra identity gets its own provider block with an `alias`. A resource picks a block with `provider`, while a module picks one with `providers`:

```hcl
provider "anthropic" {
  organization_id = var.organization_id
}

provider "anthropic" {
  alias           = "research"
  organization_id = var.research_organization_id
  profile         = "research"
}

module "research" {
  source    = "./modules/research"
  providers = { anthropic = anthropic.research }
}
```

The unaliased block takes what the environment provides, such as a federation profile in `ANTHROPIC_PROFILE` or the active login. The aliased one uses only the profile created by `ant auth login --profile research`. A single resource would select it with `provider = anthropic.research`.